**Forum thread: "Is the agent just marking its own homework?"**

*Question.* I read that Claude Managed Agents (beta) has outcomes, where the agent iterates until the work is done. If the agent that wrote my report also decides whether the report passes, why would I trust the verdict?

*Answer.* The verdict comes from a different component. When you define an outcome, which is a description of the end result plus a way to measure its quality, the harness provisions a grader for you automatically. The grader works in a context window of its own, apart from the main agent's. That separation exists so that the choices the agent made while building the artifact do not influence how the artifact is judged.

What the grader measures against is your rubric. You cannot skip it: an outcome requires one, written as a markdown document that lays out the scoring for each criterion. Every criterion is scored on its own, so the wording matters. A line such as "The CSV contains a price column with numeric values" can be checked. A line such as "The data looks good" is vague, and vague criteria make the evaluations noisy.

After an evaluation the grader writes an explanation. Either it summarizes which criteria passed and which failed, or it confirms that the artifact satisfies the rubric. The agent receives that feedback and uses it in the next iteration, so the cycle runs produce, evaluate, revise.

*Follow-up.* Can that cycle run forever?

*Answer.* No. The `user.define_outcome` event that starts the outcome has an optional `max_iterations` field. Leave it out and the value is 3. The highest value you can set is 20. The agent keeps working until it meets the outcome or uses up its iterations.